The fast decision tree in the Zoom plugin's Meeting SDK Linux runbook (Anthropic's knowledge-work-plugins repository) maps symptoms to likely causes, and its first branch covers 401 and signature errors. The entry reads: "401/signature errors -> backend signature claims/time skew/app credentials mismatch." A developer who sees such an error is thus directed to the claims in the backend-generated signature, to time skew, or to mismatched app credentials.